Error handling for code that deletes pending organization invites through the Claude API has two kinds of failure to cover. The first kind is shared by every method: the general HTTP errors of the API. The second is the code listed for this particular call, `sandbox_egress_restricted` (HTTP status 403, found in `error.details.error_code`). A handler that checks only for that code misses the general errors that the Delete Invite endpoint may also produce.